Rami Karabibar, CEO of EvenUp, described how his company and Claude divide the work in personal injury (PI) law. "PI law presents some of the toughest challenges for AI," he said in Anthropic's case study on EvenUp. He added: "Claude Opus 4.8 delivers a new level of reasoning, reliability, and long-context performance. EvenUp adds PI data, domain expertise, and purpose-built workflows."